**Writing a nightly backup of our Claude Tag Bundles. How do I include the keys for outside services?**

You can't export them by API. A Bundle is a named set of access that can hold credentials for outside services, and no endpoint of the Claude Tag API returns a credential's secret. Your backup can capture what listing Bundles returns, such as `id`, `display_name`, `description`, `instructions`, `created_at`, and `updated_at`, using an Enterprise Admin API key with the `read:claude_tag` scope. The secret values won't be part of it, so a restore plan has to get them from wherever you keep them outside Claude Tag. The Claude Tag API is in beta and is available to Claude Enterprise organizations only.